To go from a de-identified whole-slide image to downloadable OME-Zarr or OME-TIFF results, a researcher working in Claude can upload the image, look through samples and the markers on offer, and check a credit estimate ahead of submission. An inference job can be run or cancelled, and cell segmentation can be requested. All of these actions belong to the Strand AI connector, which predicts spatial proteomics from H&E slides.